**Idle sessions while a Claude Code runner waits to shut down**

Whether an idle session leaves a Claude Code self-hosted runner early in a deferred shutdown depends on one setting. If `--release-idle-session-min` is set, a session whose user has been idle for that long is released, unless that session is held. If it is unset, idle sessions stay where they are. Active sessions are served as usual during this time, with `--startup-timeout-min` and `--kill-session-after-min` still enforced. These rules cover the first `n` minutes after the first signal under `--defer-shutdown-max-min <n>`, a flag requiring Claude Code v2.1.238 or later in the Team and Enterprise public beta of self-hosted environments.